The Claude Science desktop app is subject to a minimum supported version that Anthropic may set. Admins have no setting for this floor. Once a member's installed version is older than the minimum, the app tells the member to update Claude Science, and Claude doesn't reply until the update is done. The rule describes the standalone app, which has closed: access ended on December 16, 2026 (January 8, 2027 for Enterprise), and Claude Science is now in Claude.